Writing a model ID from memory into a Claude API request risks using a value that is out of date. The current IDs for all Claude models are published together, and next to them are each model's context window, its pricing and its latency relative to the others. A developer finds that set at `https://platform.claude.com/docs/en/about-claude/models/overview.md`, the Claude Platform page named Models Overview.